**Q: When Claude hands over results from the single-cell-rna-qc skill, why does it copy files one at a time instead of the whole folder?**

The skill tells it to. In Anthropic's Bio-Research plugin, the single-cell-rna-qc skill instructs Claude that when it copies quality control outputs for user access, it should copy individual files rather than the entire directory. The stated reason is that users can then preview the files directly. So instead of copying the `<input_basename>_qc_results/` directory as a unit, Claude is directed to copy items such as `qc_metrics_after_filtering.png` or `<input_basename>_filtered.h5ad` separately.